Owen administers a team that uses MCP servers, which supply external tools, both from the terminal and from Claude Desktop. In his telemetry, some permission records name the exact server and tool, while others show only a generic label. He never turned on detailed tool logging.

The `tool_source` attribute on Claude Code's `claude_code.tool_decision` OpenTelemetry event separates the two groups. When it is `"sdk_host_builtin_mcp"`, the server is one Claude Desktop provides in-process in a session it owns. For those tools, `mcp_server_name` and `mcp_tool_name` are included in `tool_parameters` even with `OTEL_LOG_TOOL_DETAILS` off.

For user-configured servers reported as `"mcp"`, the event's `tool_name` is the literal `"mcp_tool"`. To learn which server and tool those calls targeted, Owen sets `OTEL_LOG_TOOL_DETAILS=1`, which adds `mcp_server_name` and `mcp_tool_name` to `tool_parameters` for MCP tools.